**I set `hold_key` to `"enabled": false`, so I can delete that branch from my dispatcher. Claude can't call it anymore, right?**

You can remove the implementation, but keep a path that handles the name. Disabling a member of the browser use tool (`browser_toolset_20260801`) through `configs` removes it from the tool definition Claude receives. That removal is no guarantee that a call naming the member will never arrive.

Your executor, the application code that runs browser calls, still has to respond when one does, and the correct response is an error result. In practice, give the dispatcher a fallback that returns an error result for `hold_key` and for every other disabled member, including optional ones you never turned on, such as `javascript_exec`.